**`requires_action`: the one idle stop reason that keeps the loop running**

`requires_action` means that a tool call is waiting on the client, so the turn isn't over. It is the only stop reason that the Python async tools tutorial client for Claude Managed Agents (beta) reads past when a `session.status_idle` event arrives:

```python
case "session.status_idle":
    if event.stop_reason.type != "requires_action":
        print(f"Session idle: {event.stop_reason.type}")
        break
```

Every other stop reason is printed and ends the loop. As a result, the closing `Session idle:` line can name something besides `end_turn`.